Six languages and platforms are named for SDK usage in Qdrant's agent skills for vector search: Python, TypeScript, Rust, Go, .NET and Java. A developer using a Qdrant SDK from Rust or from .NET, for example, is working within that range. The plugin that holds these skills is Qdrant Skills, made by Qdrant and found in the Claude plugin marketplace.